Suppose a research agent on the Claude API thinks, calls a tool, reads the result and repeats, with no fixed number of rounds. All of those rounds form one assistant turn, because messages holding tool results continue the turn. Lowering `max_tokens` tightens each request but leaves the turn unbounded, since the limit applies request by request. What the developer needs is a way to tell Claude what to aim for from the first call to the final answer. Claude Platform calls that feature a task budget, and it serves as a target for the turn.